**Signals of activity while Claude reasons**

A user who waits on a long task wants some sign of what is happening. Claude Platform offers several such signals, and they differ in timing and content. All of them relate to thinking, the reasoning that Claude keeps apart from its answer.

A *thinking summary* is a readable account of the reasoning, placed in a thinking block. It can be displayed in a stream, though the timing depends on the model: with Claude Opus 5.6 and Claude Sonnet 5.6, it shows up after the reasoning ends.

*Thinking titles* cover the period while Claude is still thinking. They provide a short status line for that stretch.

*Progress updates* belong to tool use. Between tool calls, Claude writes short notes on what it has found and what it will do next. An interface can present these notes as a status line and leave the reasoning hidden. An agent that searches a repository and then runs tests, for example, could surface one after each step.

The *`agent.thinking` event* is how a session in Claude Managed Agents reports thinking. It is one of the session events, and it contains no text, so there is nothing in it to quote to a user. In that product thinking is always on, the agent has no `thinking` field, and the way to tune thinking is to set effort on the agent's model.

Hiding the reasoning does not save money. Every token of thinking is billed as an output token, seen or unseen.